**Q: I uploaded my reply to a Safety Case a minute ago. Am I clear to switch the workspace to different storage now?**

A: Not yet. Under Enterprise Frontier Safeguards (EFS, in beta), responding is only half of the precondition. Before you change or remove a workspace's customer-owned bucket, respond to all of that workspace's open Safety Cases and then wait until they close.

The reason is where your reply lives. Your team responds to a Safety Case by creating a file in the bucket, such as `<organization ID>/review-responses/<case_id>.json`. If you change or remove the bucket first, Anthropic might not read that response file. The rule covers both moves: pointing the workspace at another bucket and taking it off customer-owned storage entirely.